Not every message subtype in the Python Agent SDK gets a dedicated dataclass. Those without one are delivered in a general form with a `subtype` string and a `data` dict (`dict[str, Any]`). The `session_state_changed` subtype, emitted when `CLAUDE_CODE_EMIT_SESSION_STATE_EVENTS=1` is set, is one example. The dataclass for these system messages with metadata is `SystemMessage`.

```python
if isinstance(message, SystemMessage):
    print(message.subtype, message.data)
```